**Briefing for teams that run Claude Code on Macs**

Four items in Claude Code 2.1.345 (December 10, 2026) matter to people who manage or use Macs. Three of them brought back an earlier behavior.

**Managed preferences profiles.** Admins who distribute settings through a macOS managed preferences profile need to watch where two keys sit. Placed under `Settings`, `cleanupPeriodDays` and `desktopSessionCleanupPeriodDays` were ignored again in 2.1.345, which matched how things worked before 2.1.341. Both keys must be set outside `Settings`.

**Computer use.** On macOS, apps that a user had allowed within the last 24 hours became usable again by Claude when the user typed a new prompt.

**Claude Desktop's Code tab.** This change was addressed to Claude Desktop admins and was not labeled as specific to macOS. When nothing but `allowedWorkspaceFolders` turned the sandbox on, sandboxed commands in the Code tab regained the ability to read saved SSH and cloud logins. The condition is narrow: it describes setups where that setting alone enables the sandbox.

**Self-hosted runners.** The fourth item was new and marked breaking, and it covered Linux as well as macOS. It changed who could edit the folder given to a runner as `--base-dir`. Another sandboxed session that needed to edit it had two routes: start in that folder, or have the folder allowed in user or managed settings. If a sandboxed session on the same machine can no longer write there after an update, check those two routes first.